**Design note: request routing and Remote Control in Claude Code**

**Constraint.** Remote Control works only in a Claude Code session that talks to the Anthropic API directly. When planning how a team routes its requests, check the plan against the four configurations that rule it out.

| Configuration | Effect on the session |
| :- | :- |
| A `CLAUDE_CODE_USE_*` provider variable | Uses another provider: `CLAUDE_CODE_USE_BEDROCK` for Amazon Bedrock, `CLAUDE_CODE_USE_VERTEX` for Google Cloud's Agent Platform |
| `ANTHROPIC_BASE_URL` on a host other than `api.anthropic.com` | Goes to that host, such as an LLM gateway or proxy |
| `ANTHROPIC_UNIX_SOCKET` set | Sends requests through a local socket |
| Enterprise cloud gateway sign-in through `/login` | Doesn't support Remote Control, and there is no variable to unset |

**What the user sees.**

```text
Remote Control is only available when using Claude via api.anthropic.com. CLAUDE_CODE_USE_BEDROCK is set, so this session is using Amazon Bedrock — unset it (or run in a shell without it) to use Remote Control.
```

**Version differences.** The explanatory second sentence was absent before v2.1.219, so older installs show the first sentence with no cause. Before v2.1.196, a custom base URL left Remote Control usable. From that version on it blocks the feature, even for users signed in with claude.ai.

**Recovery.** Unset the variable that the message names, for example `CLAUDE_CODE_USE_BEDROCK` or `ANTHROPIC_BASE_URL`, and restart the session. Alternatively, launch Remote Control from a session that already reaches the Anthropic API directly. A variable missing from the shell may live under the `env` key of a settings file, because Claude Code applies those variables to every session.